Someone who wants to look up feedback, review cycles, or growth areas from Claude, or to pull goals, scorecards, meetings, and team updates, can do so through a plugin on the Claude marketplace. Access is bounded by that person's permissions in Trainual, the product that the plugin connects to Claude. On the marketplace, this plugin is called Trainual.